`ActionTemplate` is the type of the `config` that an action file exports in the email-agent demo (anthropics/claude-agent-sdk-demos). An action that updates UI state is a TypeScript file in `agent/custom_scripts/actions/`. Its `config` carries `id`, `name`, `description`, `icon` and `parameterSchema`, and the last of these describes the parameters with `type`, `properties` and `required`.

```typescript
// agent/custom_scripts/actions/update-my-state.ts
import type { ActionTemplate, ActionContext, ActionResult } from '../types';

export const config: ActionTemplate = {
  id: 'update_my_state',
  name: 'Update My State',
  description: 'Update the state and show component',
  icon: '📝',
  parameterSchema: {
    type: 'object',
    properties: {
      name: { type: 'string', description: 'Item name' }
    },
    required: ['name']
  }
};
```